On Claude Models on Google Cloud (Anthropic managed), a workspace's link to its customer-owned bucket in Enterprise Frontier Safeguards (EFS, in beta) survives both canceling the subscription and deleting the project. Neither action takes the workspace off the bucket, which holds its Sealed Safety Data in your own cloud account. Complete the steps for stopping use of the bucket before doing either: move every workspace off it, confirm that new objects no longer arrive, and remove Anthropic's grants once the Anthropic account team confirms.